A meal-kit company's admin tool shows a preview of what a workspace removal will touch. For a Claude Enterprise project in the new projects experience, which holds remote sessions instead of chats, the preview reads "no chats affected", and the developer plans to verify that from the delete response.

Both assumptions fail. The Compliance API's Delete project call on such a project can affect two kinds of chats: chats of a classic project that was upgraded, and chats opened from a Cowork session. These chats can sit in any project or in none, and the delete response does not name them.

The tool has to look before it deletes. Calling List chats with the project owner's ID in `user_ids[]` and no `project_ids[]` returns the owner's chats, and the ones to keep should be exported ahead of the call. The delete is permanent and needs `delete:compliance_user_data`.